**Q: We juggle two calendar systems and finding open slots is painful. How did Blank Metal deal with that?**

Blank Metal built a calendar automation in Claude Cowork. Chief Revenue Officer Elli Rader said that beforehand the team spent at least an hour a day manually cross-referencing a locked-down Microsoft calendar against Google Calendar just to find availability. Now the job takes a single prompt. A team member types in who is needed and the name of the client. The automation then puts holds on everyone's calendars and returns a bulleted list of availability, which the team pastes into an email to the client.